SEP-1303, a Model Context Protocol (MCP) proposal created on 2025-08-05, describes what follows when a tool's validation error goes out as a Protocol Error, a standard JSON-RPC error caught by the MCP client. The model never receives the explanation for the rejection. It makes the same mistake again, several times over. The task then fails, although the model was capable of correcting itself given proper feedback, and the frustrated user has to intervene by hand.